Before an application hands Claude's schema-constrained output to a JSON parser or a tool runner, it needs to know why generation ended. A response that ended for an unexpected reason might hold output that breaks the schema, even though the request used structured outputs. The field to read is `stop_reason`, and the expected value depends on the kind of output. For JSON output, proceed only on `end_turn`. For a strict tool (one with `strict: true`), read its input and run it only on `tool_use`. Values such as `max_tokens` or `refusal` carry no assurance that the output matches.